The active `ant` profile, marked `*` by `ant profile list`, is the one that an alias-free `provider "anthropic"` block uses at a terminal. In a configuration for Anthropic's beta Terraform provider that also has a block with `alias = "admin"`, the alias-free block serves the Managed Agents resources. The active profile must therefore be the workspace login for the Claude API, not the organization-level one. `ant profile activate <profile>` makes the switch.